**I have the admin role in our Claude Console organization. What's the exact sequence for signing in to the `ant` CLI as an admin?**

With the latest `ant` installed, open a shell that you reserve for administration, since these commands change environment variables. Then run:

```bash
ant profile list
unset ANTHROPIC_API_KEY
ant auth login --profile admin --admin
export ANTHROPIC_AUTH_TOKEN=$(ant auth print-credentials \
  --profile admin --access-token)
```

The first command lists your profiles (stored sign-ins) with an asterisk on the active one. Note it so that you can switch back later. Unsetting the key matters because the SDK and CLI otherwise use it in place of the token. The login uses a separate `admin` profile, and `--admin` adds the `org:admin` scope on top of the scopes that a sign-in already requests. The last command exports the token.